**I'm new to this. When I call Run Deployment Now on the Claude API, how do I tell it which deployment I mean? Do I pass an agent ID somewhere?**

You identify the deployment itself, and you do it in the URL. The beta Run Deployment Now endpoint has exactly one path parameter, `deployment_id`. It is a string holding the unique identifier of the deployment that you want to run, and it sits between `/v1/deployments/` and `/run`:

```
POST /v1/deployments/{deployment_id}/run
```

An agent ID is not among the endpoint's path parameters. In a shell script, storing the identifier in a variable gives a URL such as `https://api.anthropic.com/v1/deployments/$DEPLOYMENT_ID/run`.